**We run a multiagent Managed Agents session with previews enabled on the session stream. I assumed subagent text would stream there too, but we never see it live. Why?**

Live previews in Claude Managed Agents, the incremental text you request with `event_deltas[]`, are scoped to a thread. A connection previews only the thread it is reading, and for the session-level stream that is the primary thread. A child thread's previews go to that child's stream and are never cross-posted to the session-level one.

To watch a subagent write, open its own stream at `GET /v1/sessions/{sid}/threads/{tid}/stream` and pass `event_deltas[]=agent.message` there. `GET /v1/sessions/{sid}/threads` lists the threads. Run a separate accumulator instance, the code that collects deltas into running text, for each connection you open.